**Disabling the built-in `/ship` and `/steward` for a whole project**

A team that wants Claude Code's built-in `/ship` and `/steward` off for everyone who starts sessions in a project's top folder can put the setting in that project's `.claude/settings.json`. Your user settings file accepts the same entry. In either file, it needs Claude Code v2.1.331 or later and a restart afterward. The entry sets `CLAUDE_CODE_DISABLE_SHIP` under `env`:

```json
{
  "env": {
    "CLAUDE_CODE_DISABLE_SHIP": "1"
  }
}
```